An Enterprise admin looking for records of Claude's use in PowerPoint will not find that activity in Enterprise audit logs. The sessions appear in a separate feature, the Compliance API, provided the organization has it enabled. Nothing extra has to be configured, since the same Compliance Access Keys cover these sessions. This is how Enterprise audit logs and the Compliance API each treat Claude for PowerPoint.